**The `prompt` input in Claude Code Action v1.0**

`prompt` is the Claude Code Action v1.0 input that takes over from two deprecated v0.x inputs. For `direct_prompt` it is a direct drop-in replacement. For `override_prompt` it is also the replacement, with a note from the migration guide to use GitHub context variables instead. GitHub context variables are expressions such as `${{ github.repository }}`, as in this v1.0 step:

```yaml
- uses: anthropics/claude-code-action@v1
  with:
    prompt: |
      REPO: ${{ github.repository }}
      PR NUMBER: ${{ github.event.pull_request.number }}

      Review this PR for security issues
    anthropic_api_key: ${{ secrets.ANTHROPIC_API_KEY }}
```